Marcus, a general counsel, is deciding whether to let his team use an automated first pass on upcoming releases. He wants the sequence of steps laid out before he agrees.

The launch-review skill in the product-legal plugin of Anthropic's claude-for-legal repository sets a fixed order once the team's configuration is loaded. Claude gets the PRD (the product requirements document) and related documents, and pulls the ticket and its comments if a tracker is connected. It then walks every category of the review framework. Each finding is calibrated against the team's table of what blocks a launch and what is merely FYI, and a novel finding must be flagged explicitly. Finally, Claude outputs a review memo in house format, and posts a summary to the ticket if the tracker is connected. The memo is a draft that a lawyer reviews, verifies and decides on.